The TypeScript compiler rejects one line in a grant-writing assistant. Its author wanted to hand extra material to a conversation that already exists, and she copied the pattern she had used for agents, environments and sessions: the resource name followed by `.create`.

Session resources are the exception to that pattern in Claude Managed Agents (beta). They are attached to a session with `add`, and there is no `create` method for them:

```
client.beta.sessions.resources.add     // Python and TypeScript
client.Beta.Sessions.Resources.Add     // Go
```

The Go name follows suit: `Add` appears where other Go resources use `New`. The remaining methods on `sessions.resources` keep familiar names: `retrieve`, `update`, `list` and `delete`. If she later wants to take a resource away, `delete` is the call, as session resources have no `archive`.